A batch of summarization traffic may sit comfortably inside its token allowance on Claude Opus 5.5 and still be too much for Claude Fable 5.2. Whatever the tier, the newer model is allotted fewer tokens. Comparing expected volume with the allowance belongs before the production switch, not after it. The figure to look up is Claude Fable 5.2's own rate limit, which is separate from that of Claude Opus 5.5.